When the Claude Approvals check finishes as neutral instead of holding a pull request for reviewers, GitHub treats that result as a pass. Exceptions exist: the check may wait for someone, fail, be withheld or never appear, for instance when the default branch's policy file is unusable or the pull request targets a different branch. This behavior belongs to observe mode, which you can recognize by a check title that begins with **(observe mode)**.